# A pairing conversation about user-defined tools on the Claude API

Mira had been asked to let a Claude API assistant look up library loans, and she brought her first questions to Tomas.

"Where do I upload my lookup function?" she asked.

"Nowhere," Tomas said. "The implementation stays with you. Claude gets two things about your tool: the schema you supply and the result you return."

"So how does the lookup happen?"

"Claude emits a structured request and something else carries it out. It never runs anything on its own. Depending on the tool, the executor is either your code or Anthropic's servers. Yours is a user-defined tool, which means you write the schema, run the code and return the results. The vast majority of tool-use traffic is that kind: calls into application-specific logic, like a database query, an HTTP call or a file write."

Mira asked what the structured request looked like.

"It's a `tool_use` block in the API response. It holds the tool's name and a JSON object of arguments. You pull the arguments out, query the loans table, and put the output in a `tool_result` block on your next request. Each call is a round trip, and your application drives the loop: Claude asks, you execute, you report back, Claude continues."

"And who decides that a lookup is needed at all?"

"That part belongs to Claude. You state which operations exist and what shape their inputs and outputs take. Claude works out from the conversation when to call them and how."

Mira said it sounded like the typed interfaces she already wired up every week. Tomas agreed on the steps: define the schema, handle the callback, return a result. The one difference he pointed to was the caller, which here is a language model picking the function.